Download Plugin Version Archive (`GET /v1/organizations/plugins/{plugin_id}/versions/{version}/content`), in Anthropic's Plugins API for Claude Enterprise organizations, accepts two kinds of credentials. One is an Admin API key that carries either the `read:plugins` scope or the `read:org_audit` scope. The other is a Compliance Access Key with the `read:compliance_org_data` scope. The `read:compliance_org_data` scope has a condition attached: the endpoint accepts it only while the Compliance API is enabled.